A founder who moves from a quick brainstorm to a research project to shipping software changes workspaces along the way, but the Claude doing the work stays the same. That is how Anthropic's "The Founder's Playbook: Building an AI-Native Startup" explains, in its chapter on the Idea stage, the relationship between its three surfaces. The surfaces in question are Chat, Claude Cowork, and Claude Code, and the guide says to pick among them by the task at hand.